Submit, check progress, retrieve: an application that sends PDFs to Claude in a batch needs all three stages, since the work happens asynchronously and answers are fetched only once processing has ended. The first stage, in the Python SDK for the Message Batches API, is the line below, where `client` is an `anthropic.Anthropic()` instance and `entries` lists the PDF requests. Its return value is the message batch object.

```python
message_batch = client.messages.batches.create(requests=entries)
```